# From Python Call to API Response: A Google Credential in Claude Tag, Annotated

The snippet below uses the Python SDK to add a credential to a Claude Tag Bundle. The Claude Tag API is a beta for Claude Enterprise organizations only, and its requests need an Enterprise Admin API key and the Claude Tag API headers.

```python
from pathlib import Path
import anthropic

client = anthropic.Anthropic()

credential = client.beta.organization.claude_tag.bundles.credentials.create(
    "capp_011CZkZjLP1cWxj5EtMmdgbq",                              # 1
    display_name="Cloud Storage reports",
    allowed_hosts=["storage.googleapis.com"],                     # 2
    auth={
        "type": "gcp_service_account_key",
        "key": Path("service-account-key.json").read_text(),      # 3
        "scope": "https://www.googleapis.com/auth/devstorage.read_only",  # 4
    },
)

print(credential.id)                                              # 5
```

1. The positional argument is the Bundle ID. In raw HTTP it fills `{bundle_id}` in `https://api.anthropic.com/v1/organizations/claude_tag/bundles/{bundle_id}`, and adding a credential is `POST /credentials` beneath that URL.
2. Only the Google API that Claude calls is listed. Claude Tag gets the access token from Google and adds it to Claude's request, and you don't need to list the token host.
3. `read_text()` passes the JSON key file's text as a string, which is what the required `key` field expects.
4. One OAuth scope is given here. More scopes go in the same required string, separated by spaces.
5. The call returns the new credential, whose `id` begins with `apc_`.

The returned object repeats the fields of the request with one gap: `key` is secret, so it is absent from `auth`, while `scope` remains. The object also gains `type` (fixed at `bundle_credential`), `bundle_id`, `read_only`, `last_used_at`, `created_at` and `updated_at`.